A student named Lena is turning raw Zoom video frames into displayable pictures for a graphics course. She used one index for all three buffers, and the colors came out wrong.

Frames from the Zoom Video SDK's Raw Data Pipe are YUV420, delivered as separate Y, U and V buffers. The conversion example on the Zoom plugin's Windows Video SDK page reads them with two different indexes. For the pixel at (x, y), the Y sample sits at `y * width + x`. The U and V samples share the index `(y / 2) * (width / 2) + (x / 2)`, which halves both coordinates and the row width.

```cpp
int yIndex = y * width + x;
int uvIndex = (y / 2) * (width / 2) + (x / 2);

int Y = (unsigned char)yBuffer[yIndex];
int U = (unsigned char)uBuffer[uvIndex];
int V = (unsigned char)vBuffer[uvIndex];
```

Lena should use `uvIndex` for both `uBuffer` and `vBuffer`.